**Retry windows for `connection_id` and `user_profile_id` after a `503`**

`connection_id` and `user_profile_id` have different retry windows after the Claude Platform OAuth (beta) revocation endpoint returns `503`, the status for an unfinished request. A `connection_id` request can be retried at any time. A `user_profile_id` request should be retried within a day. Past that point, the retry still ends active connections, but it doesn't revoke what's left of the connections that the failed request ended, such as their OAuth tokens. Send each stored `connection_id` to revoke those remains.